A contractor at a manufacturing firm uses a laptop where Claude Code signs in through the company's Cloud gateway. Back from a long weekend, he types a request and learns that his session has run out.

Claude Code prints the remedy in the error itself:

```
Cloud gateway session expired — run /login to reconnect.
```

He runs `/login` to reconnect. Two related messages could also appear when a gateway turns him away: `Cloud gateway <url> no longer accepts this session`, where `<url>` is the gateway's address, and `Gateway refused the request`. The Claude Code error reference puts these two under Authentication alongside the expiry message, so that is where he looks them up. These errors and the recovery command apply in the CLI, the Desktop app, and cloud sessions alike.